**We have thinking block clearing switched on for all Claude requests by default. Can I leave it there for the fast path that runs without thinking?**

No, take it off that path. Thinking block clearing conflicts with turning off thinking on the Messages API, and a request that uses both comes back with a 400 error. So a fast path that sends `thinking={"type": "disabled"}` to Claude Haiku 5.5, or `thinking={"type": "between_tools"}` to Claude Sonnet 5.5, needs its request built without the clearing setting. While you are auditing defaults, look for `block_binding`, a field of preserved thinking, since it returns the same 400 error when thinking is off.